A bike-rental app's agent reads local fleet files, queries a connected MCP server, and calls the app's own function for reserving a bike. With the server judging each action, the developer is asked to handle reservations but never file reads or MCP lookups, and suspects a bug.

This is how the `auto` permission policy of Claude Managed Agents works. When the server determines that a call to a built-in or MCP tool is safe, it executes as under `always_allow`, without reaching the client for approval. A custom tool differs because the application itself runs it. A safe call reaches the client, marked `allow`: the app reads `evaluated_permission` on the `agent.custom_tool_use` event, runs the reservation if the call is allowed, and returns a `user.custom_tool_result` event.

Safe file reads and MCP calls run before anyone sees them, so any tool needing human review takes `always_ask`.